**ONLYOFFICE UI components in my own React app: which skill in the ONLYOFFICE Developer Tools plugin, and which React version?**

Use `apps-ui-kit`, which targets React 19. This skill in the ONLYOFFICE Developer Tools plugin for Claude builds screens in your own web app with the ONLYOFFICE UI kit, published as the package `@onlyoffice/apps-ui-kit`. On the component side, its description names forms, dialogs, side panels, lists, empty states and toasts. Theming and translations are covered as well. A settings page with a form, a confirmation dialog and a toast after saving would draw on three of the elements that the skill lists.